**`left_mouse_down` in the Claude Messages API browser toolset**

`left_mouse_down` presses the left mouse button at a viewport coordinate and keeps it held. It belongs to the browser toolset of the Claude Messages API and takes a `BrowserLeftMouseDownInput`. The position is set by `target`, a `BrowserCoordinateTarget` that gives `x` and `y` in viewport pixels. Pairing the tool with `left_mouse_up`, which releases the button, performs a custom drag.

```json
{
  "target": { "type": "coordinate", "x": 200, "y": 150 }
}
```